A freelance developer has inherited a webshop from another contractor and finds no notes on which shipping events it is signed up for. He wants to see what exists, fix what is wrong and clear out the leftovers.

The Sendcloud plugin for Claude has an event-subscriptions group of tools that works on two kinds of object, connections and subscriptions. For each kind, the Claude marketplace listing shows tools to get, list, patch (update) and delete. The inventory tools are `event-subscriptions_scp_get_list_connections` and `event-subscriptions_scp_get_list_subscriptions`. Single items come from `event-subscriptions_scp_get_connection` and `event-subscriptions_scp_get_subscription`. Updates use `event-subscriptions_scp_patch_connection` or `event-subscriptions_scp_patch_subscription`, and removal uses `event-subscriptions_scp_delete_connection` or `event-subscriptions_scp_delete_subscription`. He connects the Sendcloud account to Claude, and access follows existing Sendcloud permissions.